A game studio's desktop administrator, Tomás, has written one instruction file that Claude Code should load for everyone. His fleet mixes Macs, Windows PCs, Linux boxes and a few WSL setups, and he needs to know where the file goes on each.

What he has written is a managed CLAUDE.md, the organization-wide markdown instruction file that applies to all users on a machine. Claude Code looks for it at a managed policy location that depends on the platform:

* macOS: `/Library/Application Support/ClaudeCode/CLAUDE.md`
* Linux and WSL: `/etc/claude-code/CLAUDE.md`
* Windows: `C:\Program Files\ClaudeCode\CLAUDE.md`

WSL uses the Linux path, not the Windows one. After creating the file, Tomás distributes it to developer machines through his configuration management system, which can be MDM, Group Policy, Ansible or a similar tool.